**Q: I've built plenty of agent loops. Why not trim old tool results myself in a few lines of Python instead of using Anthropic's feature?**

The core operation is short: find the `tool_result` blocks and replace all but the newest few with a placeholder.

```python
def demo_clear_tool_results(messages: list[dict], keep: int = 3) -> int:
    positions: list[tuple[int, int]] = []
    for mi, msg in enumerate(messages):
        if msg.get("role") != "user" or not isinstance(msg.get("content"), list):
            continue
        for bi, block in enumerate(msg["content"]):
            if isinstance(block, dict) and block.get("type") == "tool_result":
                positions.append((mi, bi))
    to_clear = positions[:-keep] if keep > 0 else positions
    for mi, bi in to_clear:
        messages[mi]["content"][bi]["content"] = "[cleared to save context]"
    return len(to_clear)
```

This version lacks token counting and automatic triggering, correct `tool_use`/`tool_result` pairing invariants, tool-specific exclusions, and awareness on the model side that clearing happened. The Claude API's `clear_tool_uses_20250919` context edit is the tested first-party version, with server-side triggering, preserved block pairing and tool exemptions.